**Q: I'm new to administering Claude Enterprise. Am I right that the feature where our endpoint screens uploaded files isn't running unless somebody switches it on?**

That's correct. The feature is called file checks, and it is part of Inference hooks. It lets your organization's endpoint allow or deny files uploaded in claude.ai chats and classic projects before Claude stores them. As Anthropic announced it on December 4, 2026, file checks are in beta on Claude Enterprise and are off by default. They stay off until an Owner turns on the setting named Check files.